When Claude Desktop on Windows asks every user to allow the Claude for Government gateway address after sign-in, the registry hive holding the policy is a possible cause. That prompt, covering the address used for model inference, appears when the values sit under `HKEY_CURRENT_USER`. An administrator deploying a `.reg` file made with the **Export** menu in the app's configuration window should read the bracketed line first and edit it where needed so that it names `HKEY_LOCAL_MACHINE`.